The xlsx skill in the excel-demo of the anthropics/claude-agent-sdk-demos repository defines a common workflow of six steps for spreadsheet tasks. Claude first chooses a tool, pandas for data or openpyxl for formulas and formatting. It then creates a new workbook or loads an existing file, modifies the data, formulas and formatting, and saves the result. The fifth step recalculates formulas with the `recalc.py` script, and the skill marks this step as mandatory whenever formulas are used:

```bash
python recalc.py output.xlsx
```

The sixth step is to verify the file and fix any errors that the script reports.